Millions of short listings flow through a second-hand clothing marketplace, and each needs a tidy title. The developer assumes that a low-priced model must come with a cramped input limit, so he has kept the job on Claude Opus 5.5 at $4 / $20 per million tokens (MTok).

Claude Haiku 5.5 is worth testing. It has a 1M context window and 128K max output, the same figures as Claude Opus 5.5, with pricing from $0.10 input and $0.50 output per MTok. Those are starting prices, so he should check the full price list before forecasting. Its default effort on the Claude API is `medium`, and its knowledge cutoff is June 2026.

Claude Haiku 5.5's thinking mode is listed as "Adaptive", meaning the model decides how much to think. It lacks the "always on" qualifier that Claude Opus 5.5 carries.